A DevOps specialist keeps a terminal session open for the agent that supervises the others, and he asks how a worker's "I have stopped" message gets typed into it.

The multi-agent-swarm plugin for Claude Code does this through tmux in `hooks/agent-stop-notification.sh`. The script builds the message from fields in `.claude/multi-agent-swarm.local.md` and targets the tmux session named in `coordinator_session`. It sends only if `tmux has-session` confirms that the session exists. It then types the message with Enter, waits 0.5 seconds, and sends a second Enter.

```bash
NOTIFICATION="🤖 Agent ${AGENT_NAME} (Task ${TASK_NUMBER}, PR #${PR_NUMBER}) is idle."

if tmux has-session -t "$COORDINATOR_SESSION" 2>/dev/null; then
  tmux send-keys -t "$COORDINATOR_SESSION" "$NOTIFICATION" Enter
  sleep 0.5
  tmux send-keys -t "$COORDINATOR_SESSION" Enter
fi
```

With the sample settings, the `team-leader` session receives "🤖 Agent auth-implementation (Task 3.5, PR #1234) is idle."